Editing connection strings was the plan at a car-rental company: after loading a backup into `<database>_restored`, its developer started listing every setting that names the database in order to repoint each one. A colleague also worried that the live data would be wiped during the switch.

A restore of self-hosted Claude Managed Agents handles both concerns with a swap of names. The restored database takes the current database's name, so connection settings keep working without edits. The current database isn't deleted. It stays on disk with `_upgraded` added to its name until someone deletes it, which is why the restore needs disk space for two databases.

```sql
ALTER DATABASE <database> RENAME TO <database>_upgraded;
ALTER DATABASE <database>_restored RENAME TO <database>;
```

The statements run on a connection to the `postgres` database. On Kubernetes, stop the dispatcher, sandbox pods, and servers first, and connect as a database administrator.